Pharmacy-counter staff at a grocery chain type stock and substitution questions into a tablet assistant built on Claude Fable 5.2, and customers stand waiting for the reply. The chain's regions buy Claude through different clouds, so the developer needs to know where a speed option exists.

Fast mode is that option. For Claude Fable 5.2 it is available in Messages API requests on four platforms:

- the Claude API
- Claude Models on Google Cloud (Anthropic managed)
- Claude Models on Google Cloud (Google managed)
- Claude in Microsoft Foundry

The region on Foundry has two extra details to handle. Fast mode there applies to deployments hosted on Anthropic, and it has its own model ID:

```json
"model": "claude-fable-5-2-fast"
```

That ID differs from the Claude API ID, `claude-fable-5-2`, so the Foundry configuration needs a separate entry.